`oneOf` and `not` both return a 400 error in Claude structured outputs, for JSON outputs and strict tools (`strict: true`) alike. Replace `oneOf` with `anyOf`. One placement rule governs `anyOf`: it can't share a schema object with keywords such as `type` or `properties`, or it also returns a 400 error. Annotations such as `title` and `description` may sit beside it. Some rules differ on Claude 5.5 and earlier models.

```json
{
  "title": "Quantity",
  "description": "A count or a label",
  "anyOf": [{ "type": "integer" }, { "type": "string" }]
}
```